**Q: Has Anthropic published a start-to-finish demo of reducing Claude API spend? Link please.**

Yes, the cookbook "Cost optimization on the Claude API":

```
https://platform.claude.com/cookbook/cost-optimization-cost-optimization
```

It is a runnable, end-to-end worked example of the cost-optimization workflow, and you fetch it when you want the full write-up. Two cautions apply. The cookbook doesn't replace the required reading: the live Pricing page and the platform guide "Optimizing for cost and intelligence" still come before any savings are sized. Also, its client-side prune recipe, which trims conversation history in your own code, doesn't account for preserved thinking. Check Anthropic's Preserved thinking page for which history edits are valid before you copy that part.